Whenever a new Claude model appears, the developer of a self-hosted meeting summarizer looks up its limits and edits a constants file by hand. Users on older installs are stuck with stale numbers until they update. He wants the app to find out for itself.

The Models API, which describes the available models, gained capability fields on March 18, 2026. Both of its endpoints started returning them:

```
GET /v1/models
GET /v1/models/{model_id}
```

The added fields were `max_input_tokens`, `max_tokens` and `capabilities`, the last of which is an object. Their purpose was to let code discover what each model supports by querying the API. His app can call `GET /v1/models` to fill its settings screen, or call `GET /v1/models/{model_id}` for the one model a user has picked, and read the three fields from the response in place of the constants file.